**Choosing how long the first turn waits for MCP servers**

Suppose a Claude Agent SDK agent should give slow MCP (Model Context Protocol) servers up to five seconds before its first turn, or should not hold for them at all. Both cases use one environment variable, passed through the `env` option: `CLAUDE_CODE_MCP_STARTUP_WAIT_MS`. A value of `"5000"` allows five seconds, and `0` drops the wait. It covers still-connecting stdio, HTTP, and SSE servers no matter where they were configured, and needs Claude Code v2.1.274 or newer. It cannot remove the waits for `permissionPromptToolName` servers or in-process SDK servers, or the 2-second allowance for named servers.

```typescript
// inside env: skip the wait
CLAUDE_CODE_MCP_STARTUP_WAIT_MS: "0"
```